**When the launching program, not Claude Code, reports a failure**

Some messages that a person sees while using Claude Code originate one layer up, in whatever started the `claude` process. That launcher might be an editor integration like the VS Code extension, or it might be an Agent SDK application. A failure to start in time, a non-zero process exit, or a missing executable on PATH can be reported this way. Messages with this origin are called wrapper and IDE errors, which separates them from the runtime errors Claude Code displays itself.